**Q: If my dates change halfway through a Novasol search in Claude, I can just say so and keep going, correct?**

Yes. The Novasol plugin for Claude, which searches holiday homes across Europe, supports refining a search on the fly. Its Claude marketplace listing names four kinds of adjustment: changing the dates, shifting the destination, tightening the budget and adding amenities. After any of these, the listing says, "the results update instantly", which is the listing's own description of the speed. So a traveler who has to move a stay back by a week, or who decides that the first set of homes costs too much, can tell Claude the new dates or the lower budget and receive an updated set of matching properties.